**I'm new to estimating and looking at a sheet from the Claude for Manufacturing plugin. How do I tell which operation a row is about, and where does the work center come from?**

Look at the first two columns of the internal cost sheet that the plugin's quote-build skill produces. The Op column holds the `op_seq`, which is the operation's sequence identifier, together with a description of the operation. Next to it, Work center / cell is filled from one of two places: the routing, or the machine class map. Machine classes are kept in the plant's `Machine classes` table under `### Machining data` in the `## Plant context` block, which lists each class with its work centers and cell.